**Four elements for governing agents with their own accounts**

Identity, least privilege, monitoring, and an insider-risk program able to respond in minutes are how organizations govern people, and Jason Clinton says agents with their own accounts and multi-day workstreams need the same treatment. Practicing these now on low-risk agents, he argues in "Zero risk isn't the job: a CISO's guide to agentic AI," prepares an organization to approve high-autonomy use cases once they come. Anthropic's Deputy CISO notes that agents of this kind are already at work inside Anthropic and at other organizations, with tools like Claude Tag.